Every Friday a warehouse analyst checks by eye whether Claude pulled the right item count out of each test order note, and the job repeats whenever the prompt changes. A task with one correct short answer fits code-based grading, which means scoring outputs with ordinary code. The Claude Cookbook recipe "Building evals" (March 3, 2024) shows an exact-match grader written as one line of Python logic:

```python
def grade_completion(output, golden_answer):
    return output == golden_answer
```

The golden answer is the expected value. In the recipe's leg-counting eval, the prompt says "Return just the number of legs as an integer and nothing else," and the golden answers are strings such as `"5"`. The analyst can ask for only the count and store the expected counts as strings. Code-based grading is very fast and highly reliable, but many evaluations, such as those with open-ended answers, do not allow it.